**Q: Can't upgrade yet. How do I get a user profile ID into requests from an earlier Java SDK on `bedrock-runtime`? We have some Python and C# too.**

Earlier SDK versions for Claude on Amazon Bedrock (`bedrock-runtime`) leave the request unattributed to an end customer unless you add `user_profile_id` to the body yourself. Java does this with `.putAdditionalBodyProperty()`. Python uses `extra_body`, here with an `AnthropicBedrock` client and your own `model_id`:

```python
message = client.messages.create(
    model=model_id,
    max_tokens=1024,
    messages=[{"role": "user", "content": "Hello, Claude"}],
    extra_body={"user_profile_id": "uprof_011CZkZCu8hGbp5mYRQgUmz9"},
)
```

C# uses `MessageCreateParams.FromRawUnchecked()` and TypeScript uses `body`. Both of those replace the entire body, so supply every request field together with `user_profile_id`. The remaining options are `request_options: {extra_body: {...}}` (Ruby), `extraBodyParams` (PHP), `option.WithJSONSet()` (Go) and `.extra_field()` (Rust).